Tenant restrictions are a Claude for Government feature for IT and network administrators who operate their agency's outbound web proxy or secure web gateway. They limit which Claude for Government tenants can be reached from the agency's network. The proxy adds a header named `Anthropic-Allowed-Tenant-Ids` to every outbound request, listing the tenants that the agency allows. Claude for Government then refuses any request that authenticates as a tenant missing from that list.